**May a server call off a request?**

Amara writes a Model Context Protocol (MCP) server that runs over the stdio transport. She has two wishes: to close a long-lived stream that a client opened, and to abandon other client requests when her server is overloaded. She hopes one message can do both.

Only the first is allowed. In MCP version 2026-07-28, `notifications/cancelled` is normally the client's way to cancel its own requests. On stdio, the server also sends it, solely to terminate a `subscriptions/listen` stream. The notification references the ID of the `subscriptions/listen` request that opened the stream. If that request had the ID `"42"`, the server sends:

```json
{
  "jsonrpc": "2.0",
  "method": "notifications/cancelled",
  "params": { "requestId": "42" }
}
```

Servers MUST NOT use this notification to cancel any other request, so Amara cannot use it to shed the overload.